For overdue invoices in Xero, there is a right tool and a deprecated one. The business-pulse skill in Anthropic's Small Business plugin tells Claude to avoid `get_contacts_and_receivables`, which the Xero server has deprecated, and to get receivables, aging and overdue amounts from `get_aged_receivables`. For revenue so far this month and the profit and loss trend, the skill calls `get_profit_and_loss`. For the bank balance, filling the same role as the QuickBooks cash read, it calls `get_cash_position`.